The `target` field of a share record in the Claude Enterprise Plugins API names the audience that a member-owned plugin was shared with. Its type is `organization` for every member, `rbac_group` for a group, or `organization_member` for one named member. A single-member target looks like this:

```json
{ "type": "organization_member", "user_id": "user_01WCz9BvGLdMYRUMmcAxMWvW" }
```

Share records come from `GET /v1/organizations/plugins/{plugin_id}/shares`, which requires the `read:plugins` scope and accepts a `target_type` filter to return one kind of audience.